An engineer who authors an IAM policy from scratch for Claude Platform on AWS must write in `sts:GetWebIdentityToken` and `sts:TagGetWebIdentityToken`. Leaving out either one makes requests fail with a 403 `permission_error`. The extra statements are unnecessary when the principal holds both actions by another route. Administrator access is one such route. The other is attaching one of three AWS managed policies: `AnthropicFullAccess`, `AnthropicLimitedAccess` or `AnthropicReadOnlyAccess`.